Each spring a science fair platform collects student project reports as PDFs, and a volunteer developer wants Claude to write a one-line description of every report in a single submission. He knows how a normal message looks but not how to wrap many of them together.

The Message Batches API does the wrapping. In Python, each entry of `requests` has a `custom_id` that identifies it and `params` that hold the model, the token limit and a user message with the PDF and the question. Here `pdf_data` is a base64-encoded report:

```python
import anthropic

client = anthropic.Anthropic()
message_batch = client.messages.batches.create(
    requests=[
        {
            "custom_id": "my-first-request",
            "params": {
                "model": "claude-opus-5-6",
                "max_tokens": 1024,
                "messages": [
                    {
                        "role": "user",
                        "content": [
                            {
                                "type": "document",
                                "source": {
                                    "type": "base64",
                                    "media_type": "application/pdf",
                                    "data": pdf_data,
                                },
                            },
                            {"type": "text", "text": "Describe this project in one line."},
                        ],
                    }
                ],
            },
        },
    ]
)
```

More reports mean more entries. Processing is asynchronous, so the descriptions are retrieved after it ends.